**Q: I just added the Google Merchant Center by Markifact plugin to Claude and I've never used Markifact before. Does it include anything that shows a beginner the ropes?**

It does. One of the plugin's seven skills, `getting-started`, is meant for onboarding or for guidance on the plugin's workflow. It teaches how to use the Markifact plugin in three areas: discovering and running marketing operations, selecting connections and accounts, and working with files. Use it when your question is about how the plugin itself works. Once you have an actual Google Merchant Center task in mind, such as fixing a disapproved product, a different skill named `google-merchant-center` is the one for starting that task and picking the Merchant Center account.